**Webpage or desktop: which tool does Claude use for each?**

*Half of my task is reading a website. The other half is dragging things around in a native desktop app. Which tool covers what?*

The two halves map to two different tools. For the website, Claude works through the browser use tool, which lets it navigate, read, and interact with webpages. For the native app, Claude works through the computer use tool, where it receives screenshots of a desktop and acts with the mouse and keyboard. You can run either tool from Anthropic's Python or TypeScript SDK, using the browser toolset class or the computer toolset class. Both classes are in beta.